**cURL for a US regional Claude model on Bedrock**

*Need a plain cURL call to Claude on Amazon Bedrock, US routing, no SDK. What URL and auth flags?*

Call the `invoke` path on the `bedrock-runtime` host with a `us.`-prefixed model ID, which selects the US regional endpoint (CRIS). Signing is handled by `--aws-sigv4`, your access key and secret go in `-u`, and the session token travels in the `x-amz-security-token` header. You also need a `content-type` header:

```bash
curl https://bedrock-runtime.us-west-2.amazonaws.com/model/us.anthropic.claude-opus-5-6/invoke \
  --aws-sigv4 "aws:amz:us-west-2:bedrock" \
  -u "$AWS_ACCESS_KEY_ID:$AWS_SECRET_ACCESS_KEY" \
  -H "x-amz-security-token: $AWS_SESSION_TOKEN" \
  -H "content-type: application/json" \
  -d '{
    "anthropic_version": "bedrock-2023-05-31",
    "max_tokens": 1024,
    "messages": [{"role": "user", "content": "Hello, world"}]
  }'
```

Notice that `us-west-2` shows up in both the hostname and the signing string. It is a region that the `us.` prefix covers.